**Another MCP server is mounted below ours in the URL path. Does that matter for the Keycloak realm?**

*Ours is `https://mcp.example.com/tickets`, and a different team runs `https://mcp.example.com/tickets/reports`.*

It matters, and that layout needs changing first. When you, as Keycloak administrator, brief the operator of the self-hosted Claude Managed Agents deployment, two conditions apply to what they list for the realm. They list only this one MCP server's full URL, and no other server may sit under that URL's path.

The reports server is under the path of the tickets URL, so it breaks the second condition. If agents will use the reports server as well, it needs its own realm, since each realm covers just one MCP server.